**My understanding is that I can repoint my domain with Domain for Anything by WeInc and my email addresses on that domain won't break. Correct?**

Yes, according to WeInc. Its listing for the Domain for Anything plugin in the Claude marketplace says: "Email on the domain keeps working." The plugin points a domain you own at a destination such as a Notion page or a Shopify store. WeInc issues the https certificate and supplies one DNS record for you to add where you bought the domain, and WeInc says mail on the domain carries on after the domain has been pointed.